**One round of budget left and an idea I haven't tried**

*I'm running the eval hill-climbing loop on a Claude app for my team lead, who signed off on the plan. We're nearly out of budget, the score is still going up, and there's an obvious fix untested. Wrap up silently?*

Tell your lead where things stand and offer to extend. Every round ends with a check of the stopping condition agreed in the plan, but the budget works as a guide rather than a wall. Approaching it with the score still climbing, or with an obvious idea untried, is a reason to raise an extension instead of stopping cold, and you have both. Make sure the climb is real first: rising point estimates with overlapping intervals over several rounds suggest a plateau.